**Work center to cell mapping in data-consolidate**

The `data-consolidate` skill of the Claude for Manufacturing plugin assigns each work center to its cell through the `Machine classes` table in the Plant context, the block that holds the plant's setup profile. The mapping uses the table's `Work centers` and `Cell` columns. When the map does not list a work center, the skill names it and leaves its cell null instead of guessing from the work center's name.